**By hand or in plain words: a Claude Sheets comparison**

Several tasks in Claude Sheets, the spreadsheet built into Claude (beta on Pro, Max, Ultra, Team, and Enterprise plans), have both a manual route and a described route. The described routes are available to people who can edit the sheet and don't require the chat. When Claude does the work, it counts toward usage limits.

| Task | By hand | In plain words |
|---|---|---|
| Chart | Select cells with numbers, choose "Insert chart" in the toolbar or right-click "Make chart," and pick a type | Select data, choose "Insert chart," describe it, select "Make this chart" |
| Coloring by rule | Select cells, then "Conditional formatting" in the toolbar or right-click menu | Type a rule like "red if over budget," select "Write rules" |
| Filter | Right-click a cell in a table, select "Filter" | Type the rows to show, like "top 10 by revenue" |
| Formula | Write it yourself | Type =, describe it, select "Write this formula" |

A described formula comes back for approval with "Keep" or "Discard." Short descriptions such as "=sum B2 to B5" may produce the formula right away, ready to select. Error cells follow the same approval pattern through "Fix with Claude," while the alternative label "Ask Claude to fix" opens the chat.

To sort, right-click a cell and open the sort menu, using "Custom sort" for more than one column. Both sorts and filters can be set for yourself only or for all users of the sheet.